**How strict is the report template? Bullets, prose, length?** *Preserved-thinking migration, Claude API. Our team has a house style.*

Use your house style. A preserved-thinking migration report, which records how an integration's history edits invalidate earlier thinking blocks and what was done about them, fixes just two things: the order of sections and the required table columns.

The order runs as follows: assumptions (scope, traffic classes, platform and model, enforcement status, quality bar); baseline; causes found; changes; causes measured and decided; reasoning lost by routing; production setting, CI replay and alert; next step or approvals needed.

The causes table must carry `Pattern | Site (file:line) | Traffic class | Deliberate? | Conversations affected | First-break turn | Reasoning lost (turns)`. Beyond that the format is flexible, so choose prose or bullets and whatever length suits each section.